**Hi, new here. My manager said to try Mythos 5.2 "with the automatic thinking" through our Foundry account, and I can't work out where to start. Help?**

The feature is called adaptive thinking: Claude determines on each request whether to think and for how long. On Microsoft Foundry, first find out which hosting option your account uses. Claude Mythos 5.2, 5.1, and 5, along with Claude Fable 5.2, 5.1, and 5, are listed for adaptive thinking through the Messages API on Microsoft Foundry (hosted on Anthropic). Microsoft Foundry (hosted on Azure) lists neither family. So use the Anthropic-hosted option, call the Messages API, and include this setting:

```json
{"thinking": {"type": "adaptive"}}
```